Auto-fix for pull requests, a feature of Claude Code cloud sessions, depends on the Claude GitHub App. The app must be installed on the repository that holds the pull requests. Installing it on a repository also enables Auto-fix for pull requests in that repository. Connecting GitHub with `/web-setup` gives sessions access to repositories without the app, but Auto-fix still needs the app installed.